An engineer at a bicycle shop's online store is writing a small app that shows past conversations with a customer, including emails, and lets staff reply from the same screen.

Three permissions cover it. The Zoom plugin for Claude, part of `anthropics/knowledge-work-plugins`, carries a granular scopes reference that matches Zoom Contact Center endpoints to OAuth scopes, the permission strings an app requests. It lists "List message history" under `contact_center:read:messaging:admin`. Both "List work item message history" and "List email message history" fall under a different resource, `contact_center:read:engagement_log:admin`. Replying uses "Send a message", which maps to `contact_center:write:messaging:admin`.

```
contact_center:read:messaging:admin
contact_center:read:engagement_log:admin
contact_center:write:messaging:admin
```

Because email history is mapped to `engagement_log` and not to `messaging`, she includes the second scope to show emails alongside the other messages.